Live captions for a company's all-hands meetings come from a service that Priya operates. Dropping out mid-meeting is her worst outcome, so she wants settings that fight hard to connect and stay connected.

The Zoom plugin for Claude, a partner-built plugin, includes an RTMS (Real-Time Media Streams) bot example with an aggressive profile labelled for a high-priority production bot:

```bash
export RTMS_CONNECTION_MAX_ATTEMPTS=10
export RTMS_CONNECTION_RETRY_DELAY_MS=3000      # 3s
export RTMS_RECONNECT_MAX_ATTEMPTS=5
export RTMS_RECONNECT_BASE_DELAY_MS=1000        # 1s
export RTMS_KEEPALIVE_INTERVAL_MS=3000          # 3s (minimum)
```

Compared with the example's defaults of 5 connection attempts and 3 reconnect attempts, this profile tries 10 times to connect and 5 times to reconnect, the top of both recommended ranges. It waits 3s between initial attempts and starts mid-stream backoff at 1s. Keep-alive pings go out every 3s, which is the minimum the example cites from Zoom's docs.